Effort support on Amazon Bedrock depends on the API as well as the model. Effort is the control over how many tokens Claude spends when responding. Seven models have it listed for Managed Agents but not for the Messages API: Claude Fable 5.2, Claude Mythos 5.2, Claude Opus 5.6, Claude Opus 4.6, Claude Opus 4.5, Claude Sonnet 5.6 and Claude Sonnet 4.6. The reverse holds for a single model, Claude Mythos 5, which is listed for the Messages API only. This comparison covers Amazon Bedrock, not Amazon Bedrock (bedrock-runtime).